# Questions about the session token on a Claude Code self-hosted runner

Self-hosted environments are in public beta on Team and Enterprise plans. Each session has a JWT whose `act` claim identifies its creator. Both wrapper scripts, which start in place of the Claude Code binary, and the `checkout` lifecycle hook, which replaces the built-in clone, receive it as `CLAUDE_CODE_SESSION_ACCESS_TOKEN`.

**How does a wrapper read the claims?**
It calls `self-hosted-runner decode-token`. An argument takes precedence as the token's origin, `CLAUDE_CODE_SESSION_ACCESS_TOKEN` comes second, and stdin comes last.

**Which claim should credentials be keyed on?**
The stable Anthropic user ID in `act.sub`:

```bash
"$CLAUDE_RUNNER_CLAUDE_BIN" self-hosted-runner decode-token \
 | jq -re '.act.sub // "" | select(startswith("user:"))'
```

The wrapper trades that ID for short-lived credentials, AWS credentials for instance, through its own helper. It exits 1 when extraction or exchange fails, and finishes with `exec "$CLAUDE_RUNNER_CLAUDE_BIN" "$@"`.

**What if the exchange needs an email?**
Read `.act.email` and plan for it to be missing. It is present only when the creating surface recorded it, and CLI-dispatched sessions can lack it.

**What does the `checkout` hook get?**
Besides the token, it has `CLAUDE_RUNNER_API_BASE_URL` for session-scoped calls, `CLAUDE_RUNNER_SESSION_ID` in tagged `session_...` form for logging and correlation, and `CLAUDE_RUNNER_SESSION_UUID` in canonical UUID form. The command above doesn't work there, because `CLAUDE_RUNNER_CLAUDE_BIN` isn't set in that hook.

**What changes behind a self-hosted Agent Proxy?**
`decode-token` needs a runner that registers directly. The `checkout` hook needs direct registration as well to verify the token, or to send it anywhere other than a git fetch from Anthropic-managed git.